The `build-zoom-bot` skill in the partner-built Zoom plugin for Claude is intended for automation that joins meetings, captures media, or reacts to live session data. Its description field sets out when it applies:

```yaml
description: Build a Zoom meeting bot, recorder, or real-time media workflow. Use when joining meetings programmatically, processing live media or transcripts, or combining Meeting SDK, RTMS, and backend services.
```

Meeting SDK and RTMS are the two Zoom technologies that the skill treats as the core path for implementing a bot.